**Need a one-liner: Claude Opus 5.6, Amazon Bedrock, `ant` CLI. And does it work unchanged for older models?**

With the latest version of `ant`:

```bash
ANTHROPIC_BEDROCK_REGION=us-west-2 ant messages create \
  --model global.anthropic.claude-opus-5-6 \
  --max-tokens 1024 \
  --message '{role: user, content: "Hello, world"}'
```

The `--model` value is an inference profile ID: the routing prefix `global`, a period, then the base model ID. Claude Opus 5.6 is a Covered Model, so meet its data retention requirement first.

Swapping the ID isn't enough for Claude models numbered 4.6 or lower, such as Claude Opus 4.6 or Claude Haiku 4.5. The CLI sends API version `2026-10-21` by default, and those models don't support it on Bedrock. To call them, supply a request body on stdin and set `anthropic_version` to `bedrock-2023-05-31` in it.